A reviewer flags a pull request from Lena, a backend engineer. Her cleanup script checks each skill identifier against a strict regular expression and a fixed character count before it sends a request to remove an old revision. The check passes for every identifier she has seen so far.

The script calls the Claude API's Delete Skill Version endpoint (`DELETE /v1/skills/{skill_id}/versions/{version}`, in the beta API reference). Its `skill_id` path parameter is a string holding the skill's unique identifier, and Anthropic warns that the format and length of these IDs may change over time. A pattern or length check built on today's IDs could therefore reject valid ones later.

Lena drops the regular expression and the length test, widens the database column that stores the value, and passes `skill_id` through exactly as she received it.